# Member FAQ: Claude Science in Cowork when your organization has ZDR

*For members of organizations with zero data retention (ZDR) for Claude Code. Claude Science is in beta and adds scientific research tools to Claude.*

**Can I use Claude Science in a chat?**
No. ZDR for Claude Code rules out chat. Cowork on your own computer is where you use it, unless your organization also has HIPAA compliance enabled or a customer-managed encryption key for only some workspaces. Keep in mind that Cowork sessions aren't covered by ZDR.

**What has to happen before I start?**
An Owner makes sure Cowork is on, selects **Set up** in **Organization settings > Claude Science**, and turns on **Members' computers**.

**How do I add Claude Science?**
Add **Claude Science** from **Plugins** or **Customize** in the sidebar. If an Owner installed it for you, there is nothing to add.

**Which app version do I need?**
Start your Cowork task in the Claude desktop app, version 19.28495.1 or later. The Reviewer, which has Claude check its work, needs a new task in version 19.56994.0 or later.

**Can I run work on a server or cluster?**
Yes, over SSH. In the desktop app, go to **Science** in the sidebar and choose **Add compute** under **Remote compute**. Pick a machine or add one, select **Start new task**, and send your message.

**Do organizations without ZDR ever follow these SSH steps?**
They do when they are Team or Enterprise organizations using Claude Science in Cowork with **Chat and Cowork unified** off. For them, SSH, research sites, the Reviewer, and interactive viewers work as they do under ZDR.